**Glossary: data terms in eval hill-climbing for Claude apps**

Hill-climbing is the practice of improving a Claude-powered app in rounds against a fixed eval. The *analyzer* is the step that reads transcripts and proposes the next change.

**Train.** The cases whose transcripts the analyzer reads in each round.

**Test.** In the default train/test split, every case outside train. It is scored in each round alongside train and stays closed to the analyzer. Its score decides which round wins and is the headline result.

**Validation.** An optional third slice for large evals of about 150 cases or more. It is scored each round to choose the winner, which lets test be held back until the end so that the final number is untouched by round selection. Most evals do not gain enough from it to justify the extra bookkeeping.

**Cross-case metric.** A metric such as pairwise ordering or ranking, which fragments when computed inside a slice. With such a metric, or with a small set, no split is made. The whole set is scored every round, reps reduce the noise, and the analyzer reads a few targeted failure transcripts instead of a fixed slice.

**Reps.** Repeated runs of the same prompt. Model outputs vary between runs, so repetition tightens the estimate, which is most valuable on a small set or when the budget has room. With more than one rep, a case's result is written as "k of N reps passed". Reps reduce only the noise that they re-sample: if a runner builds a generated artifact once and reuses it for every rep, the build's variance remains.

**Directional.** The label that the report gives to per-round scores when nothing is held out. A gain that holds across reps is real signal, but the headline is for iterating, not for publishing.